A text content block in the beta Claude Messages API is an object with `type: "text"` and a `text` string that must be at least 1 character long. Two further fields are optional: `citations`, and `cache_control`, which creates a cache control breakpoint at that block. The optional `cache_control` field also exists on image, document and search result blocks.

```json
{"type": "text", "text": "Hello, Claude"}
```